**Letting users ask questions during a long-running tool**

Picture an agent whose tool takes minutes to return, while the person chatting with it has a follow-up question. If the agent issues that call from a short script it wrote, it stays free to respond and to carry on with other tasks. Claude Managed Agents provides this behavior through async tools, available in beta under the header `managed-agents-2026-04-01`. The option is switched on in the request that creates the session. From then on, the client reacts to each tool call at the moment its event shows up.